**Q: Our Claude API agent has always collapsed big tool results into one-line extracts after each work phase. Is that still fine on models with preserved thinking?**

Not on Claude models that run the preserved-thinking check, which compares the conversation as sent; Anthropic's Preserved thinking page says which models those are. Client-side pruning rewrites earlier turns, and on those models that invalidates every later thinking block. No workaround keeps those blocks valid. Change the approach in two places. Size tool results and images before the first request that carries them, so they never need shrinking afterward. When you must clear content later, use the server-side edits: context editing (clearing old tool uses or thinking) or compaction (summarize and continue), neither of which counts as an edit.